**`when_to_use` in Claude Code skill frontmatter**

`when_to_use` is an optional field in the YAML frontmatter of a Claude Code skill's `SKILL.md` file. It gives Claude extra context about when to invoke the skill, for example trigger phrases or sample requests. In the skill listing, Claude Code appends this text to the skill's `description`. The two fields share one cap: their combined text is truncated at 1,536 characters to reduce context usage, so put the key use case first.

```yaml
---
name: api-conventions
description: API design patterns for this codebase
when_to_use: Requests such as "add an endpoint" or "fix this error response"
---
```